**Q: One process has to talk to two workspaces on Claude Models on Google Cloud (Anthropic managed), and an env var holds only one value. What now?**

Give each client its values as constructor arguments. An argument takes precedence over the matching environment variable, such as `ANTHROPIC_GOOGLE_CLOUD_PROJECT` or `ANTHROPIC_GOOGLE_CLOUD_WORKSPACE_ID`. In Python:

```python
from anthropic import AnthropicGoogleCloud

staging = AnthropicGoogleCloud(project="my-project", workspace_id="wrkspc_...")
prod = AnthropicGoogleCloud(project="my-project", workspace_id="wrkspc_...")
```

Spelling follows the language:

| Language | Project | Workspace |
|---|---|---|
| Python, Ruby | `project` | `workspace_id` |
| TypeScript, PHP | `project` | `workspaceId` |
| Go | `Project` | `WorkspaceID` |

Note that Go capitalizes both letters of `ID`. All of these clients are in beta.